**The example-plugin: a reference for Claude Code extensions**

Anthropic's claude-plugins-official repository on GitHub contains a plugin at `plugins/example-plugin` whose purpose is demonstration. Its README describes it as "A comprehensive example plugin demonstrating Claude Code extension options." The options it covers are skills, legacy commands and servers for the Model Context Protocol (MCP), which a plugin uses to integrate external tools.

Five files make up the plugin, and each has a distinct job:

- `.claude-plugin/plugin.json` holds the plugin metadata.
- `.mcp.json` holds the MCP server configuration.
- `skills/example-skill/SKILL.md` is a model-invoked skill that supplies contextual guidance.
- `skills/example-command/SKILL.md` is a user-invoked skill, which is to say a slash command.
- `commands/example-command.md` shows the legacy slash command format.

The pieces differ in how they start working. The example slash command waits for the user, who runs it by typing `/example-command [args]`. The example skill and the example MCP server need no typed command, because both activate based on task context.

Two of the five files carry the name `example-command`, one under `skills/` and one under `commands/`. The version in `skills/` uses the format that the README prefers, in which every skill is a `SKILL.md` file in a subdirectory of its own. The file in `commands/` is retained as a reference for the older layout.